**Gaining write access and losing read access**

Farah develops a notes app that connects to a Model Context Protocol (MCP) server. Users first approve reading. When they try to edit, the server demands a write permission, the app asks for exactly that, and afterwards reading fails. She assumed the server would repeat the earlier permission in its demand.

This is the step-up authorization flow, in which a server challenges a client for additional scopes (named permissions). The 2026-07-28 revision of the MCP specification clarified how scopes accumulate there (SEP-2350). Clients request the union of their previously requested scopes and the newly challenged scopes. Servers are not required to include previously granted scopes in a challenge.

The server behaved correctly, and the fix belongs in Farah's client. It remembers the scopes it has already requested and, when challenged for the write scope, asks for the read and write scopes together.